**Will the proxy attach my referenced secret to any host?**

*I assumed that once a secret is set up on the self-hosted Agent Proxy, it gets added wherever a session sends a request. Right?*

No. A secret reference is a credential saved in claude.ai as `secret:<id>`, with the real value kept on the proxy's side. The id names an entry in the proxy's secrets file, and each entry has an `allowed_hosts` list. The self-hosted Agent Proxy adds the value only to requests for hosts on that list, and it refuses any other request that needs the value.

```yaml
example-api-token:
  material: file:/etc/agent-proxy/secrets/example-api-token
  allowed_hosts: [api.example.com]
```

With this entry, the token goes to `api.example.com`. A request to a different host that needs the token is refused.